**Values set before launch reach managed hooks in Claude Code**

An organization's managed hook in Claude Code inherits the environment the program started in, the same as any other child process. That starting environment is chosen by the person, who may set `PATH`, `LD_PRELOAD` or `CLAUDE_CODE_SHELL_PREFIX` ahead of launch or in their own settings files. This holds even though a person's plugin is refused a write to `LD_PRELOAD` through `$.env.set`. The `sec-default` mod's README records this limit.